Background runs, direct delegation and mid-turn advice are set separately when a Claude Managed Agents (beta) agent is created, and leaving one unset does not always mean off. Background runs of many agents stay on unless disabled; their member is `workflows`. Delegation, including the roster of named workers, also stays on; its member is `subagents`. Advice from another model stays off until requested through `advisor`. All three belong to the `multiagent` block of type `multiagent_20261001`, which Amazon Bedrock does not take.